**Q: We launched Claude Tag in one public channel last week. Do I have to redo setup to get Claude into our private planning channel or a few other ones?**

No, setup doesn't need to be repeated. Pairing covers the whole Slack workspace, and adding Claude Tag to another channel happens inside Slack. Open the channel you want and run:

```text
/invite @Claude
```

The same command handles both of your cases: it is how you add Claude to a private channel, and how you add it to more channels after launch. Run it once in each channel where you want Claude. After launch, people can tag Claude in any channel it has joined.